**Recurring repository reviews that connect to the last review**

Someone who wants a repository reviewed repeatedly, by an agent that cannot modify it, can build a scheduled reviewer with read-only access on the Claude Agent SDK. Continuity comes from two features: the agent resumes its session, and its schema-validated verdicts tie every review to the one before. The Claude Cookbook covers this design in an August 2026 recipe filed under Claude Agent SDK and Agent Patterns, named "Build a scheduled repository reviewer."